While reviewing a pull request for an events company's iPhone app, a team lead notices that a junior colleague has placed a Zoom signing credential inside the app itself. She wants a clear rule to cite about what belongs on the phone and what does not.

The environment-variables reference for the Zoom iOS Meeting SDK, in the partner-built Zoom plugin of anthropics/knowledge-work-plugins, has two notes on this:

- "Keep secrets server-side only."
- "Consider storing only short-lived meeting tokens in app memory."

The first note is a direct instruction. It covers `ZOOM_SDK_SECRET`, which the reference describes as the server-side signing secret. The second is phrased as something to consider. The lead asks her colleague to move the secret to the server, and she suggests that the app hold nothing in memory beyond short-lived meeting tokens.